**A traced client and an untraced client side by side in Java**

Consider a Java program whose user-facing Claude API calls should appear in OpenTelemetry traces, while a background batch of test prompts would only clutter them. Two Anthropic Java SDK clients solve this, since tracing can be switched off client by client. The background work uses a client whose builder was given `openTelemetry(false)`.

```java
var client = AnthropicOkHttpClient.fromEnv();
var quietClient = AnthropicOkHttpClient.builder().fromEnv().openTelemetry(false).build();
```

The first client needs a tracer provider registered before its first call that should be traced.